**Square brackets and `argument-hint`: two ways to show a placeholder in a Claude Code skill**

Square brackets and the `argument-hint` frontmatter field both let a Claude Code skill show a placeholder without it turning into `&lt;branch&gt;`, which is how `<branch>` displays in `description` or `when_to_use`. The first option changes the brackets in place:

```yaml
description: Deploy [branch] to staging
```

The second moves the placeholder to its own line in the `SKILL.md` frontmatter:

```yaml
description: Deploy a branch to staging
argument-hint: <branch>
```

Before relying on `argument-hint` in a skill that you also upload to claude.ai or the Skills API, check whether the field is accepted there.